Which paths does a Claude Tag Bundle credential cover right now? The Activity Feed won't answer, since its rule events never hold path prefix text and a comparison of two events misses edits to it. Where to look depends on the credential. Ordinarily, read the credential to get the current text. For a read-only credential, open claude.ai, the only place where its paths appear. The Claude Tag API is a beta that Claude Enterprise organizations alone can use.